Each month Priya, who administers Claude for a state health department, visits six organizations one after another and copies their usage figures into a single spreadsheet for the budget office.

The tenant portal in Claude for Government can do that collection for her. Release 2026.12.02.1 added an **Analytics** page to the portal, in beta, that shows usage for every organization in the tenant. It also shows estimated spend on self-managed seat tiers. Priya selects the organizations she reports on, reads the totals for that selection, and takes a CSV download for the budget office. Release 2026.12.04.1 changed the page to show the last 30 days of usage when it is opened from the menu, so she checks the period before downloading. The spend figures are estimates, and she labels them that way in her report.